An in-house programmer at an auction house is writing a Windows app for remote bidding. The auctioneer needs to send his camera to bidders and watch his own picture at the same time.

The Zoom Video SDK for Windows has a video preview option for this. The `video-sdk/windows` skill in the partner-built Zoom plugin (anthropics/knowledge-work-plugins) lists it as an alternative to subscribing to your own canvas. It goes through `IZoomVideoSDKVideoHelper`, obtained from `sdk->getVideoHelper()`, and uses two separate calls:

```cpp
IZoomVideoSDKVideoHelper* videoHelper = sdk->getVideoHelper();
videoHelper->startVideo();  // Start transmission

// For preview rendering
videoHelper->startVideoCanvasPreview(selfVideoHwnd, aspect, resolution);
```

`startVideo()` starts transmission. `startVideoCanvasPreview` renders the preview into the window handle `selfVideoHwnd` with the chosen aspect and resolution. This option works for self video only. To show the bidders, the skill recommends the Canvas API, calling `subscribeWithView` on each remote user's `GetVideoCanvas()`.